Surveys are among the six research methods covered by the user-research skill of Anthropic's Design plugin, published in the knowledge-work-plugins GitHub repository. The skill describes them as best for quantifying attitudes and preferences. It lists a sample size of 100+ for surveys and a time of 1-2 weeks.